**Q: I'm new to this. When Claude Desktop says it "may stop connecting to some older servers", which connections is it talking about?**

It means the connections made by commands that Claude runs in chats and tasks, such as `curl`, `git`, and `ssh`. After the security change, when Claude runs those commands there, they will stop connecting to HTTPS and SSH servers that support only older encryption methods. Two examples of such methods are finite field Diffie-Hellman key exchange and DSA keys. The word "only" matters, because the usual fix is to add newer methods alongside the server's current ones. The change covers Claude for Government and Claude Desktop on third-party (3P), and servers should be ready by January 4, 2027.